An empty object on a Claude Enterprise chat does not prove that nobody ever tagged it. Being placed in a project hides a chat's own tags until it is moved out again, and the project's tags are not shown in their place. A deleted chat, marked by a populated `deleted_at`, looks the same, as does any chat in an organization without tag eligibility. Parsers for the Compliance API's List chats and Get chat messages responses should therefore expect `{}`, never `null`, in the `tags` field.